**Q: `UserPromptSubmit` only fires when a human actually types something, right?**

That's not quite right. In the Claude Agent SDK, the `UserPromptSubmit` hook fires when a prompt is submitted, and that includes a turn that Claude Code starts on its own. A callback registered for this event shouldn't assume that a person typed the prompt it is seeing.

Hooks are callback functions that run your code in response to agent events, and a typical job for this one is injecting additional context into prompts. You register it under the `UserPromptSubmit` key in the `hooks` field of your agent options. It is one of the ten hook events available in both the Python and TypeScript SDKs.